After a privilege log has been reviewed, the lawyer is the one who chooses what happens next. To support that choice, Claude is instructed to finish by laying out options fitted to the review it has just produced, following the next-steps decision tree given under `## Outputs` in CLAUDE.md. The tree itself counts as the output. This closing instruction is part of privilege-log-review, a skill in the litigation-legal plugin of Anthropic's claude-for-legal repository.